**Does adding an item widen or narrow a Claude Tag domain entry?**

A further host, port, method or path pattern in an existing list gives a request one more way to fit that list. It doesn't excuse the request from the other lists. A request whose method and port both fit still goes unmatched if its host fits nothing. That is how the `match` object works in a Claude Tag Bundle's allow and block entries: at least one item in each of `hosts`, `ports`, `methods` and `path_patterns` must fit. The Claude Tag API is a beta limited to Claude Enterprise organizations.